**The Slack plugin is remote-server only**

The Slack plugin for Claude Code and Cursor IDE works only with a remote server. Its configuration connects to the MCP server that Slack hosts at https://mcp.slack.com/mcp. A local installation of that server is not required, and it is not supported either. The plugin's README lists this point under its notes and limitations.